**Q: My PDF looks like a form, but it has no fillable fields at all. How is Claude supposed to handle that with Anthropic's pdf skill?**

The pdf skill in the anthropics/skills repository tells Claude to fill such a form by adding text annotations. Placing them requires coordinates, and the skill's FORMS.md sets an order for getting those. Claude first tries to extract coordinates from the PDF structure, because that method is more accurate. If needed, it then falls back to visual estimation. The structure attempt is done with the skill's `extract_form_structure.py` script, which pulls out text labels, lines and checkboxes with their exact PDF coordinates.